A developer experience lead hears that Claude Code "feels slow" in the monorepo, and that some tool "keeps failing." He has been collecting complaints in a survey, but nobody can name the tool or say whether the wait is in the model call.

Claude Code's OpenTelemetry events describe each interaction in detail and can replace the survey. With a logs exporter such as `OTEL_LOGS_EXPORTER=otlp` enabled, he can analyze tool result events for four things: which tools run most often, how often each succeeds, their average execution times, and how errors cluster by tool type. The success rates and error patterns point to the failing tool.

For the slowness, he should track API request durations alongside tool execution times. Comparing the two identifies the performance bottleneck, showing whether sessions spend their time waiting on API requests or on a particular tool.